**Tracing lives in the web app, but the worker stays silent**

An architecture studio uses Claude Managed Agents with a self-hosted sandbox to run rendering scripts. Its web app already reports OpenTelemetry traces, yet nothing shows what happens while the scripts run.

In a self-hosted sandbox, tool spans come from the environment worker in the Anthropic Python, TypeScript, or Go SDK, not from the API. Two things are required to collect them.

First, set up Anthropic SDK tracing in the process that runs the worker: install the latest SDK, register a tracer provider (the OpenTelemetry object that creates spans and hands them to an exporter) before the first call, point an OTLP exporter at the observability platform, and configure any SDK options.

Second, allow network traffic from the sandbox to the observability platform or OpenTelemetry Collector, so the exported spans can reach it.